# How to Set Up Claude Cowork for an Intercompany Reconciliation

These steps prepare Claude Cowork to reconcile two entities' intercompany balances and draft journal entries (JEs) at month-end close.

**1. Open the connector settings.** In Cowork, go to Customize → Connectors. Connectors let Cowork work directly with your systems, and you control the permissions and access.

**2. Connect the tools for this job.**

- NetSuite pulls general ledger (GL) detail and intercompany subledgers straight from the system of record.
- Microsoft 365 builds the reconciliation workbook in Excel, with working formulas, tie-outs, and a JE upload tab.
- Google Drive is optional. It reads the FX rate sheet and the prior-period recon from the shared close folder.

**3. Gather the files in one working folder.** Drag in both entity subledger exports, the FX rate sheet, your JE template, and last month's recon. A March folder might start with these files:

```
FY26-Close / Intercompany / March
  subledger-US-mar.xlsx
  subledger-EMEA-mar.xlsx
  fx-rates-mar-2026.xlsx
  JE-template.xlsx
```

**4. Point Cowork at that folder.** The folder works in both directions: Cowork reads its inputs there, and it writes the matched workbook and the JE draft back to the same place.

**5. Create a Cowork project from your intercompany folder.** With a project in place, the FX policy, the materiality threshold, and the JE template stay attached for every close.

Once these steps are done, enter the reconciliation request in Cowork with the folder selected in the chat bar.